**What has to be on a `PutObject` request for the EFS transcripts role to allow it?**

For a transcript write under `transcripts/*` in an Enterprise Frontier Safeguards (EFS) customer-held Amazon S3 bucket, the `TranscriptsWritesNamingTheKey` statement sets these conditions:

```yaml
Condition:
  StringEquals:
    aws:SourceIdentity: anthropic-efs-transcripts
    s3:x-amz-server-side-encryption: aws:kms
    s3:x-amz-server-side-encryption-aws-kms-key-id: {"Fn::GetAtt": [RetentionKey, Arn]}
  "Null":
    s3:if-none-match: "false"
```

The session needs source identity `anthropic-efs-transcripts`. The write must ask for SSE-KMS (`aws:kms`) and name the stack's key, `RetentionKey`, by its full ARN, so every transcript is encrypted under that key. It must also carry `If-None-Match`, which makes S3 refuse a write onto a name that is already taken.